**My call to delete a Claude Tag Bundle Domain failed, and the HTTP status alone doesn't tell me much. Where do I find the actual reason?**

Read `error.details.error_code` in the response body. The Delete Bundle Domain method of the beta Claude API puts its specific error code in that field, for example `domain_read_only` with status 400 or `api_key_scope_missing` with status 403. Several codes share one status, so the field is what tells them apart: three codes come with 400, four with 403 and one with 409. Your handler should also be ready for the general Claude API HTTP errors, because any method, this one included, can return those too.